`pluginSuggestionMarketplaces`, the managed settings key that names the marketplaces whose plugins Claude Code may suggest, doesn't control every suggestion a user can see. In a cloud session's conversation or in the desktop app's Code tab, Claude can suggest plugins whether the administrator has set the key or not. Suggestions in those two places are turned off separately.